**Can your company offer EFS on Google Cloud? A decision guide**

Enterprise Frontier Safeguards (EFS, in beta, or Preview in Google Cloud's wording) on Claude models on Google Cloud (Google managed) suits a company that serves Claude to its own end customers from a Google Cloud project and wants retained prompts and responses held in its own Cloud Storage bucket. Work through these questions before starting.

**Does the traffic include protected health information (PHI)?** If so, do not use EFS for it. A Business Associate Agreement (BAA) with your cloud provider does not change that answer.

**Does your company have a BAA with Anthropic?** Then EFS is not currently available to your organization on this platform.

**How was your Anthropic organization created?** It has to be on the Claude Console, set up as a company. One created through Google Cloud Marketplace does not qualify. You also need the Organization Admin role in it.

**Do you have a suitable project?** You need a Google Cloud project where you hold the Owner role, that carries no production traffic, and that serves only end customers with EFS.

**Is the workload batch prediction?** EFS does not cover it.

**Do you need a regional endpoint?** Ask your Anthropic account team before using one.

**Do you use domain-restricted sharing or VPC Service Controls?** Speak with the account team first in either case.

If nothing above blocks you, gather the tooling: the gcloud CLI, signed in with `gcloud auth login`; the `ant` CLI; `jq`; and Terraform at version 1.9 or later.